**Q: Playbooks rot when tools get swapped or services renamed. How does the On-Call Kit notice?**

Through the Drift check, a required weekly part of the `handoff` skill in Anthropic's On-Call Kit. Among the things Claude flags:

- any binding in `STACK.md` (the file mapping capabilities to connected tools) that failed or returned a 403 during the week's work
- any reference file whose first-checks cite a tool or query that no longer responds
- anything in the `deploys` feed or announcement channels suggesting infrastructure changed under the playbooks: a migration completed, a tool replaced, a service renamed

Claude also compares the routine registry, the "Standing work" canvas, with the channel's actual routines. It fixes the registry and flags any routine that exists but was never registered.